Hamid, a technical writer, is documenting his team's Claude Code habits. The word `ultrathink` keeps appearing in his prompts as subject matter, and he wants the keyword off. He also wants subagents to stop copying his session's effort level.

Claude Code 2.1.316 added an environment variable for each wish. `CLAUDE_CODE_DISABLE_ULTRATHINK` turns the `ultrathink` keyword off. `CLAUDE_CODE_SUBAGENT_EFFORT` sets the effort level that subagents run at when nothing else names one, instead of having them inherit the session's level.

The first variable is relevant to Hamid because of what the keyword does in his editor. The same release changed VS Code so that `ultrathink` runs its turn at `xhigh` effort and shows in a rainbow in the chat box, as it does in the terminal.